**Troubleshooting: a cloud thread in a Claude project is missing an MCP tool**

*Applies to:* Projects (public beta on Pro, Max, Ultra, Team, and Enterprise plans), where Claude runs each task as a thread. A cloud thread is one that runs as a cloud session.

*Symptom:* a cloud thread can't call an MCP tool that you expected it to have.

*Check 1: is the server installed only on your computer?* MCP servers that live only on your machine never reach cloud threads, and the same holds for local skills, plugins, and tools. Only a thread that Claude runs on your machine through Remote Control uses the local installation. Cloud threads take their MCP tools from connectors, which are MCP servers attached to your claude.ai account. Connect the server once at claude.ai/customize/connectors.

*Check 2: does this thread have the connector?* At claude.ai/code, open the running thread, open the **+** menu beside its message box, and select **Connectors** to see which ones the thread has. If the connector is off, an earlier change may explain it: switching a connector off in this menu removes it from that thread and is also saved as your account default. New threads and claude.ai chats then begin without it until you switch it on again.

*Check 3: have you written to the thread since the fix?* A connector that you add or reconnect reaches a cloud thread after the next message you send to that thread. If you have just connected the server and the thread still lacks the tool, send the thread a message.